**Q: My colleague says prompting can't improve parallel tool calling in Claude. True?**

No. Claude's latest models already have a high success rate unprompted, and a prompt wrapped in `<use_parallel_tool_calls>` tags can raise it to about 100 percent. The block tells Claude to maximize simultaneous calls for speed and efficiency, for example 3 parallel calls to read 3 files. It sets limits too: a call whose parameter values come from an earlier call runs sequentially, and Claude should never use placeholders or guess missing parameters.

Placement matters on Claude Fable 5.1 in long agent loops. There, send the instruction as a turn-scoped system message after each round of tool results.